**Questions and answers: the `coding-agent` example and its skill**

*What is `backend-conventions`?*
It is an example skill, a `SKILL.md` file kept under `examples/managed-agents/coding-agent` in the GitHub repository anthropics/terraform-provider-anthropic. The YAML frontmatter at the top of the file sets `name: backend-conventions`, and its description reads "House rules for the backend monorepo — apply them to every change and review."

*What else does the surrounding example set up?*
The `coding-agent` configuration creates an agent for Claude Managed Agents. A skill is one of five things that come with that agent; the others are MCP servers, a vault, a memory store and a custom tool.

*Which credential does the example need?*
It needs an API key or profile for the target workspace. The other Claude Managed Agents examples in the repository share that requirement, apart from `bedrock`, which needs AWS credentials.

*Where do tests go, and how are they run?*
According to the skill, tests are `*.test.ts` files kept next to the code, and `pnpm test` is the command that runs them.

*What does the skill ask of commits and pull requests?*
Commits follow Conventional Commits, and each pull request holds one logical change.

*Does the skill point to any other file?*
Yes. Its last line is "See CHECKLIST.md before opening a pull request," which directs the agent to consult `CHECKLIST.md` ahead of that step.